**The stall window**

The stall window is how long Claude Code waits for output from an agent in a dynamic workflow before it ends that attempt. A dynamic workflow is a script Claude writes to orchestrate many subagents. Two kinds of waiting are excluded from the stall window: time the agent spends waiting on its own tool calls, and time it spends waiting for a usage limit to reset.